The follow-up cleanup after migrating a `limited` Claude Managed Agents (beta) cloud sandbox consists of two actions:

1. Move out any Claude API calls that sandbox code still makes with a key from the session's organization (the organization running the session) or from one of its trusted organizations.
2. Remove those keys, wherever they are stored, including keys held as vault credentials.

This work is separate from the migration steps, which remove only API keys owned by other organizations and leave these ones in place.